**Q: I'm stuck choosing axes for a positioning map. Which ones does the marketing plugin's competitive-brief skill suggest?**

A positioning map plots competitors on a 2x2 matrix, and the competitive-brief skill in Anthropic's knowledge-work-plugins repository lists five common axis pairs for it:

- **Price vs. Capability**: low cost / basic vs. premium / full-featured
- **Ease of Use vs. Power**: simple / limited vs. complex / flexible
- **SMB Focus vs. Enterprise Focus**: self-serve / individual vs. sales-led / team
- **Point Solution vs. Platform**: does one thing well vs. does many things
- **Innovative vs. Established**: new approach vs. proven track record

The skill says to use the two most important dimensions for your market, then identify which quadrant is underserved or where your differentiation is strongest.